The `platform` value in `cma-values.yaml`, the sandbox values file of self-hosted Claude Managed Agents, must be `eks`, `aks`, or `generic` when sandboxes are to run under `runc`, the standard container runtime. The Kubernetes cluster itself has to be outside Google Kubernetes Engine (GKE). Using `runc` waives only the need for a sandboxed runtime: the cluster must still satisfy the rest of the requirements for other clusters.